**We're a partner in someone else's program, and we don't run it. Does the EULER plugin for Claude do anything for our side, like letting us register a deal?**

Yes. EULER's listing in the Claude marketplace addresses partners directly: "Partners can register deals and access live data across their pipeline, enablement, certifications, payouts and more." By that description, a partner gets one named action, deal registration, along with access to live data in four named areas: pipeline, enablement, certifications and payouts. The words "and more" indicate that the listing does not treat those four as the full set. EULER is a plugin for managing a partner program and accessing the Partner Data Lake with Claude.